**Q: Workflow for fine-tuning Claude 3 Haiku in Amazon Bedrock?**

Anthropic's July 10, 2024 announcement laid out three stages. First, prepare a set of high-quality prompt-completion pairs. These show the ideal outputs you want Claude to give for a particular task. Second, the fine-tuning API, which was in preview at that time, uses your data to create your own custom Claude 3 Haiku. Third, test and refine the custom model through either the Amazon Bedrock console or the API, continuing until it meets your performance goals and is ready for deployment.